A trade journalist covering asset managers is assembling a timeline of large investment firms that brought an AI model into their stock-picking teams. She needs one entry pinned to an exact day and wants to know who made it public.

The entry she is after is dated September 10, 2026. On that day T. Rowe Price, a global investment management firm, and Anthropic jointly announced that Claude was expanding across T. Rowe Price's investment organization. Her timeline should credit both companies and call the move an expansion. It covered two groups: portfolio managers and analysts, who were working with Claude and Claude Cowork on their research, and developers, who were building investment tools with Claude Code. Anthropic published the news under the headline "T. Rowe Price brings more of Claude to its investment process."